Compliance API access on Claude Platform on AWS starts in the Claude Console, where it has to be turned on. Doing so takes two things together: the Admin role and the `UpdateComplianceSettings` IAM action. Once it is on, AWS credentials work for reading the Compliance API's Activity Feed and for using the Safety Cases API. The Safety Cases API is in beta.